**Finding prospects and tracking marketing with Claude**

Who should the owner call today, and which prospects look like the customers the business values most? In the Claude for Small Business plugin, those questions, along with outreach written in the owner's own voice, belong to the pair `/grow-pipeline` and `/call-list`. For a view of the marketing side, covering competitor changes, customer comments, and what is working, the owner runs `/marketing-monday`.